A memory version object is the item type in the `data` array of List Memory Versions, a beta Claude API endpoint on Amazon Bedrock. Each one records a single change to a memory and has `type: "memory_version"`. Its other fields are:

- `id`, `memory_id` and `memory_store_id`
- `content`, `content_sha256` and `content_size_bytes`
- `created_at` and `created_by`
- `operation` and `path`
- `redacted_at` and `redacted_by`

The content fields, `path` and the two redaction fields can be `null`.